**I want my status bar to show what my Claude Code background sessions are doing. What should it read from?**

Have it poll `claude agents --json --all`. The `--json` output is the supported way for outside programs to read session state, whether that's a status bar, a scheduler, or another Claude session overseeing background work.

```bash
claude agents --json --all
```

The `--all` flag matters for polling because it keeps sessions in the list after their process has exited. For each entry, look at three fields: `state` (such as `working`, `blocked` or `done`), `status` (`busy`, `waiting` or `idle` for a live process), and `waitingFor` (what a waiting session is blocked on). Agent view, which these background sessions belong to, is in research preview.